A small team maintaining a climbing-gym membership assistant is writing its first operations runbook. Under "AI model upkeep" there is only a blank line, and nobody is sure what routine belongs there.

Anthropic lists four best practices for handling Claude model deprecations, and they fit the runbook directly:

1. Regularly check the documentation for updates on model deprecations.
2. Test the application with newer models well before the current model's retirement date.
3. Update the code to use the recommended replacement model as soon as possible.
4. Contact the support team for help with migration or with any questions.

A deprecated model still functions but is no longer recommended, and a retired one fails every request. The team assigns one person to the regular check and records support as the place to turn when a migration stalls.